A tabletop role-playing app keeps a campaign's whole chat history and drops the oldest turns when it grows too long, so the narrator forgets early plot points. The Python backend calls Claude through Amazon Bedrock's `bedrock-runtime` endpoint.

Compaction on demand summarizes a conversation when the request asks for it. It is in beta, limited to supported models, and available through the InvokeModel API, not the Converse API. Anthropic's SDK calls InvokeModel and puts betas in the request body.

```python
from anthropic import AnthropicBedrock

client = AnthropicBedrock(aws_region="us-west-2")

response = client.beta.messages.create(
    model="global.anthropic.claude-opus-4-6-v1",
    max_tokens=16000,
    betas=["compact-2026-09-04"],
    messages=[
        {"role": "user", "content": "The party enters the cave."},
        {"role": "assistant", "content": "A troll blocks the path."},
        {"role": "user", "content": "We offer it bread."},
    ],
    compaction={"type": "summarize"},
)
```

For Claude Opus 4.6, install with `pip install -U "anthropic[bedrock]<2"`, since the latest SDK's default API version can cause a 400 error. Resumable Messages is also available on this endpoint, in beta, through InvokeModel.